Marta maintains a Python library for parsing weather data. She wants automated bug review on incoming changes without hosting a server of her own.

The pull request review crew, found in `pr-review-crew/` in the GitHub repository anthropics/claude-quickstarts, is a group of Claude agents that reviews each pull request that is ready for review. It runs in GitHub Actions through one workflow file, `review.yml`, which has five jobs:

- **crew** does the review.
- **write** follows it and updates the crew's one comment.
- **recount** runs on each review and on each edit of the pull request.
- **dismiss** runs on a comment that starts with `/crew dismiss`.
- **queue** runs in a merge queue.

Before Marta adds the workflow to her library, the crew's CI README advises trying it on a scratch repository first.